A knowledge graph build that extracts entities and relations from thousands of documents with Claude can run at half price if its results are not needed right away. The trade is time for money: accept a wait of as long as 24 hours and receive 50% off. Extraction work that can tolerate this delay should go through the Message Batches API, as the Claude Cookbook guide "Knowledge graph construction with Claude" suggests.